# How effort and thinking off interact on Claude Platform

Claude Platform offers two ways to spend less on reasoning. Effort is a level, such as `low` or `high`, that a developer lowers for faster or cheaper responses. Turning off thinking is a Messages API setting, `thinking.type`, that makes Claude answer with no reasoning first. The two controls are linked in several ways.

**Effort can be a precondition.** Three models accept a thinking-off value only when effort is `high` or lower:

| Model | `thinking.type` value |
| --- | --- |
| Claude Opus 5 | `disabled` |
| Claude Haiku 5.5 | `disabled` |
| Claude Sonnet 5.5 | `between_tools` |

This ceiling is the same on the Claude API, Amazon Bedrock, Claude Platform on AWS, Google Cloud and Microsoft Foundry.

**Effort can be fixed for a conversation.** On models with this ceiling, the effort level can't change partway through a conversation, so it has to be chosen at the start. "Thinking types by model", in Thinking configuration, names the affected models.

**Effort is sometimes the only control.** Managed Agents always think and have no off setting. An agent that should reason less gets a lower effort level on its model. Turning off thinking exists only on the Messages API, on select models, with a value that the chosen model accepts.

**Effort travels better between models.** Some models always think, Claude Sonnet 5.6 among them. A request that turns off thinking fails on such a model. A request at low effort works there, and it also works on models that allow thinking off. With lower effort, Claude can still think about the occasional hard request.